Python code that hands a Pydantic model to `stream()` or `parse()` through the deprecated structured outputs parameter can leave it alone when migrating to Claude Opus 5.6 from Claude Opus 4.1 or 4.5. The Claude SDK transmits the model as `output_config`, so no beta header is required. A schema dictionary gets different treatment: from v1.0 of the Python SDK onward, it triggers a `TypeError`, and the value should go in `output_config.format`. The parameter in both cases is `output_format`.